Version retirement is an action Anthropic can take on its zero data retention (ZDR) eligibility list, which Claude Platform companies match their own customers (end customers) against. Every version carries an `elst_` ID. After retirement, marking an end customer with that ID fails: the user profile update, `POST /v1/user_profiles/{id}` with the `platform-efs-attestation-2026-11-05` beta, returns `400`. Recovery takes two steps. Match the end customer against the newest version, then set `efs_edc_20261119` in `policy_attestations` with the newest version's ID as `eligibility_list_id`.